Progress in AI shows up on tasks that Claude fails today, so a test of new models needs some items beyond current reach. At least two of five items should be hard enough that Claude would probably fail them now, which is what the Claude Academy prompt requests. The set should also stay small and come from your own work. These are the design principles for the personal benchmark in the beta course "AI Fluency for Scientists."